Ad reports, assets, authors, publications, products and images each appear in the name of a tool that Claude can be given for a beehiiv workspace. The matching identifiers are `get_ad_report`, `get_asset`, `get_author`, `discover_publications`, `duplicate_product` and `generate_image`. A user looking for these six tools will find them listed under the beehiiv connector, an entry in the Claude marketplace on claude.com.